**`CLAUDE_CODE_PROJECT_DIR_NAME` needs `CLAUDE_CONFIG_DIR`**

`CLAUDE_CODE_PROJECT_DIR_NAME`, the environment variable in Claude Code v2.1.234 or later that names the directory holding a session's transcripts and auto memory, has no effect while `CLAUDE_CONFIG_DIR` is unset; Claude Code ignores it. The name you choose doesn't change with the working directory, so under the default `~/.claude` it would merge the transcripts and auto memory of every project into a single directory.